**Why a managed hook no longer sees the organization's base URL**

Credential helpers, managed MCP servers and managed hooks stopped receiving an `ANTHROPIC_BASE_URL` set by an Enterprise Admin Console organization as of Claude Code 2.1.336. A user in one of these organizations who wants to know how the organization's sign-in relates to their own `ANTHROPIC_BASE_URL`, or which AWS profile the organization picked, can read both in rows that this version added to one command:

```
/status
```